For async tools, the conversation is the Claude Messages API's only record of a call's state. An async call is one whose first `tool_result` has `status: "running"`, and it counts as running until its final result appears in `messages`. The API doesn't report which calls are in that state. The application therefore runs the work, keeps track of the running calls itself, and sends each result when it's ready.